Leaving declined tickets out of a cost calculation would miss charges, since the Claude API bills some refusals. For that reason, the ticket classifier that Anthropic shows for evaluation in Python captures token counts first and only then looks at whether Claude refused. If it did, the early exit hands back blank strings for summary and intent, marks the prediction incorrect, and still includes the token data, which came from `message.usage`.

```python
usage = message.usage  # read before the refusal check
if message.stop_reason == "refusal":
    return "", "", False, usage
```